**What goes in `source` for Anthropic's provider, and is there a separate download?** *I'm reviewing a colleague's Terraform pull request and want to check that line properly.*

The value must read `anthropics/anthropic`, with an "s" on the first part:

```hcl
terraform {
  required_providers {
    anthropic = {
      source = "anthropics/anthropic"
    }
  }
}
```

With that block in place, `terraform init` fetches the Anthropic Terraform provider (in beta) from the Terraform Registry, so that command is the installation step.

You're right to look closely. No other source address is official. Providers run with access to your Anthropic credentials, which means that one installed from a different address could read them. Reject the pull request if the line says anything else.